**Finding the place to add a local MCP server**

To add a local MCP server in Claude Desktop on third-party (3P), a user whose administrator permits it has two possible paths, depending on what the app shows. The first place to look is the **Developer** page under **Settings**. When no such page exists, the fallback begins at **Settings > Desktop app**: clicking **Manage** beside **Extensions** and scrolling down leads to the **Local MCP servers** area.